**Migrating our gateway config from `supplier: env` to OAuth tokens. YAML example for self-hosted Claude Managed Agents, please.**

Replace the `credentials` block in the server's settings file with this one:

```yaml
inference:
  credentials:
    supplier: oauth_exchange
    assertion:
      url: "https://app.example.com/assertion"
      auth: { type: mtls, cert_file: /etc/callback/client.pem, key_file: /etc/callback/client.key }
    exchange:
      token_url: "https://login.example.com/oauth2/token"
      grant_type: "urn:ietf:params:oauth:grant-type:jwt-bearer"
```

Under `assertion`, `url` is the HTTP callback that you build to return an assertion (a signed statement, usually a JWT), and `auth` is how the server authenticates to it, here with a client certificate. Under `exchange`, `token_url` is your OAuth token endpoint, where the server trades the assertion for the access token that it sends to your model gateway. Swap in your own URLs and file paths.